`user_profile.enforcement_action_opened` and `user_profile.enforcement_action_resolved` are the two user profile event types in organization webhooks, a beta on the Claude API. Their delivery isn't live, which means Anthropic doesn't send them. Registration still works: you can set up webhook endpoints (URLs that receive events about your organization) for both types, and you can write your handler against the documented event format.